A shared agent runtime runs an agent at scale, the same way in evals and in production. Anthropic's article "Don't let infrastructure slow down your agent build" (December 14, 2026) says the first version of an agent usually runs on an engineer's laptop, which works for a demo. In its invoice agent example, 100 test cases with five trials each is already 500 runs. Without a shared runtime, a few hundred sequential runs are too slow, state is hard to maintain between errors, nobody else can reproduce the result, and the score means less because the tested environment is not the deployed one.